**I'm a Python person, and I was telling a colleague that the email-agent demo in anthropics/claude-agent-sdk-demos started out as a Python script. She thinks I'm wrong. Who's right?**

Your colleague is. Version 1.0.0 of the email-agent demo, dated 2025-08-01, was implemented in TypeScript, with a class named `EmailSearcher`. That version was the initial release, published under the name Email IMAP Search Script, so TypeScript was the language from the first release.

The rest of the 1.0.0 release matched that choice. It came with a TypeScript configuration and an npm package configuration, its unit tests covered `EmailSearcher` functionality, and its API documentation described the `EmailSearcher` class.